**The incomplete-response notice in Claude Code**

A streamed reply can break partway through. If Claude has by then completed a block of text or a tool call, or has started one after finishing its thinking, Claude Code keeps the completed output and appends an error ending in `The response above may be incomplete.` It avoids re-sending the request because that could execute the same tool calls a second time. The sentence before the notice identifies the cause.

`Server error mid-response` reports an overloaded or 5xx error during the stream. It requires v2.1.199 or later; earlier versions threw the partial output away and failed the whole turn.

`Connection lost mid-response` covers a dropped connection, and also a proxy or gateway that closes the response body cleanly too early.

`Your computer went to sleep mid-response` means that the machine slept while streaming. On wake, Claude Code regards the connection as broken and reads no further.

`Part of the response never arrived` signals a dropped stream event, which left a later event pointing at missing content. Before v2.1.281, the turn ended with `API Error: Content block not found` instead.

`The response stream was malformed` means that an event targeted an already finished content block or was damaged: invalid JSON, missing content, or content that mismatches the event's type.

`The response stopped arriving` describes an open connection that went silent until the streaming idle watchdog aborted it. Before v2.1.222, it could fire wrongly on gateways reached through `ANTHROPIC_BASE_URL` or `ANTHROPIC_AWS_BASE_URL` while keep-alive pings still flowed; upgrading ends that. The byte watchdog does not wrap gateways reached through a provider base URL such as `ANTHROPIC_BEDROCK_BASE_URL`.